**What counts as a "sentence support" on these student pages? I've seen the term but I'm new to teaching.**

In the `k12-lesson-plan-creation` skill for Claude for Teachers, a sentence support is plain text printed where students write. It takes one of two forms. The first is a starter the student begins from, such as "One central idea is…". The second is a fill-in frame whose blanks are sized for the student's handwriting. The skill sets a firm limit on what a support may do: it helps the student start, not answer, and it never pre-fills what the task asks for. If the task asks for the central idea, the starter leaves that idea for the student to write.